An office manager at a furniture importer keeps hearing her brother, a developer, describe how his job changed: he explains what he wants and then checks the result. She wonders whether anything similar is planned for people who live in spreadsheets and meetings. Anthropic addressed that in its article "More ways to work with Claude: Sheets, Whiteboards, and Interactive Connectors." It said Claude Code had moved engineers from manually coding line by line to describing ideas and reviewing what Claude built, and that its goal was to bring that shift to every team. The article announced three new artifact types, meaning kinds of work product Claude builds with a team: Claude Sheets, Claude Whiteboards and Claude Data. It also announced an upgrade to interactive connectors and said Claude Meetings was coming soon.